**How do I know the right value for `JWT_ISSUER` in LiteLLM when Claude Desktop users sign in with SSO?**

`JWT_ISSUER` has to match the `iss` (issuer) claim of the token that reaches your gateway. By default, Claude Desktop sends an ID token, and the `iss` in that token is the **Issuer URL** you enter in the app, under **Gateway SSO IdP (OIDC)**. With the default token, then, the two settings hold the same string.

For Microsoft Entra ID, enter `https://login.microsoftonline.com/YOUR_TENANT_ID/v2.0` as the Issuer URL in Claude Desktop, and put the same value in LiteLLM's `config.yaml`:

```yaml
environment_variables:
  JWT_ISSUER: https://login.microsoftonline.com/YOUR_TENANT_ID/v2.0
```

Replace `YOUR_TENANT_ID` with the Directory (tenant) ID from your Entra app registration.